**Report routines in Claude Tag**

The weekly or daily report is one type of routine in Claude Tag, where a routine is work that Claude runs on a schedule and posts in a channel without waiting for a mention. A report routine can deliver a status digest, a summary of the decisions that were made, or a list of what is blocked or waiting. The other routine types are continuous monitoring and regular checks.